# Worked example: researching a topic with Claude's web search

A student is preparing a short briefing on quantum computing. She opens a chat in the Claude app, picks Sonnet 5.5 (one of the models that support web search, Claude's feature for consulting the live internet), and turns on "Web search" from the "+" menu. If she had the new Claude experience there would be no toggle to set, and on a Team or Enterprise plan an Owner or Primary Owner would have had to enable the feature for the workspace first.

Her prompt:

> Use web search to find recent news on quantum computing. Draw on several different sources and combine them into one overview.

The opening words are deliberate. Including "Use web search" or "Search the web" in a prompt is the way to ensure that a search takes place. The second sentence asks for multiple sources, which Sonnet 5.5 can gather and synthesize into a comprehensive view of the topic.

An indicator shows that the search is running, and the reply arrives with citations and source links. Before copying anything into her briefing, she opens the cited pages and compares them with each other. Claude strives for accuracy, but cross-referencing the citations is how a reader gets the full picture of important information.

One link fails to open. This is a known limitation of web search: website links occasionally don't function. She can't confirm that claim from the dead link, so she checks it against the other citations. Had a critical decision rested on the briefing, she would have relied on authoritative sources for it.